**A refusal with no policy attached**

An operations analyst charts which permission rule governed each call that an agent made to tools on an MCP server. A few refused calls list no rule, and he labels them "old data".

The label is wrong. On an `agent.mcp_tool_use` event in Claude Managed Agents (beta), the `evaluation` field names the resolved `permission_policy` behind the decision. It is absent in one situation only: the server refused the call before any policy applied, for example because the named tool is not enabled in the session. Such a refusal has `evaluated_permission` `deny`.

Age does not explain the gap, because an event recorded before the field existed reads as the arm that its `evaluated_permission` implies, `always_allow` for `allow` and `always_ask` for `ask`. The analyst should relabel those rows "refused before policy" and check whether the tool is enabled in the session.